**Our identity provider has no dynamic client registration. Does that rule out OAuth for our MCP server behind an MCP tunnel in Claude Enterprise?**

It doesn't. First find out whether the provider supports Claude's own OAuth client, which uses a Client ID Metadata Document. You need your own client when the authorization server supports neither that nor dynamic client registration.

In that case, register an OAuth client with the authorization server, record the client ID, and set the callback URL to this value:

```
https://claude.ai/api/mcp/auth_callback
```

One condition narrows the choice. If the connector uses the Tunnel OAuth configuration setting, which holds the OAuth endpoint URLs, the options are dynamic client registration or your own client, so your provider would need your own.